**curl call for List Spend Limit Increase Requests**

List Spend Limit Increase Requests can be called on the Claude API with one curl command. The URL is `https://api.anthropic.com/v1/organizations/spend_limit_increase_requests`. One header sets `anthropic-version` to `2026-10-21`, and the other passes the `ANTHROPIC_API_KEY` environment variable as a bearer token in `Authorization`. No query parameters are needed.

```bash
curl https://api.anthropic.com/v1/organizations/spend_limit_increase_requests \
    -H 'anthropic-version: 2026-10-21' \
    -H "Authorization: Bearer $ANTHROPIC_API_KEY"
```